**Will my observability platform understand Claude's spans, or will they arrive as a proprietary blob?**

*I've been burned by vendor-specific formats before.*

The attributes follow a shared standard. Spans emitted by the Claude API and by the Anthropic SDK use attributes from the OpenTelemetry GenAI semantic conventions. A span is one step in a trace, such as a model request or a tool use.

Recognition depends on your platform. One that supports the GenAI semantic conventions can recognize Claude's spans with no extra setup, so that support is the thing to verify on your side. The conventions are published at https://github.com/open-telemetry/semantic-conventions-genai.